**Q: Claude Platform requests fail with a 400, `cmek_key_network_blocked`. Do I need to recreate the key?**

Check your network rules first, because the key itself might be healthy. With customer-managed encryption keys (CMEK), the `cmek_key_network_blocked` error says that the network access controls of your key management service stopped Anthropic's request. A KMS firewall and an IP allowlist are examples of such controls. To fix it, allow Anthropic's published IP addresses in the network rules of your key management service. When those rules already look correct and the 400 persists, contact Anthropic support.